To change one option for Claude in a Slack channel, a board game publisher's script first fills in every other option, on the assumption that a request must be complete.

That work is unnecessary with the Claude Tag API, a beta for Claude Enterprise organizations only. It has six settings: `enabled`, `instructions`, `model`, `environment_id`, `guest_policy` and `reply_mode`. Each is optional in a request, so an update can carry just one:

```json
{"settings": {"model": "opus"}}
```

Responses work differently and always hold all six settings, however few the request sent. For a one-off edit, no script is needed at all. An organization owner can change the same settings in claude.ai under **Organization settings > Claude Tag**, at claude.ai/admin-settings/claude-tag.